# Code review: Linux settings file ahead of a Claude Enterprise migration

Claude Desktop is in beta on Linux, and it moves from a cloud provider to Claude Enterprise by the same steps as on other platforms. The keys are JSON in the root-owned file `/etc/claude-desktop/managed-settings.json`. Here is an excerpt submitted for review before the app update:

```json
{
  "chatSessionRetentionDays": 30,
  "taskSessionRetentionDays": 30,
  "codeSessionRetentionDays": 30,
  "requireCoworkFullVmSandbox": true
}
```

**Comment 1: retention.** These values make Claude Desktop delete chats and sessions unused for 30 days, and deleted ones can't migrate. Raise all three to `3650` before updating the app. Had these settings come from a bootstrap server or a Claude apps gateway, the edit would belong there.

```json
{
  "chatSessionRetentionDays": 3650,
  "taskSessionRetentionDays": 3650,
  "codeSessionRetentionDays": 3650
}
```

**Comment 2: the sandbox key.** `requireCoworkFullVmSandbox` has had no effect so far, because the app on the cloud provider ignores it. Claude Enterprise does apply it: tasks then run only in the VM sandbox, and the migration waits until the key is gone. Drop it as part of the configuration change and leave it out, since restoring it stops users from continuing their migrated tasks. If the organization needs tasks confined to the VM sandbox in Claude Enterprise, raise that with the Anthropic account team before migrating.

**Comment 3: ownership and permissions.** Confirm how the file is deployed. When it fails the ownership and permission rules, Claude disregards every key in it, including the corrected retention values.

**Comment 4: keyring.** Each computer needs an unlocked desktop keyring, such as GNOME Keyring or KDE Wallet, so that Claude can protect what it saves.